# Briefing: changed defaults and names in Claude Code 2.1.143 and 2.1.144

Teams that maintain internal instructions for Claude Code should check three items against the version they run.

**PowerShell on Windows (2.1.143).** The PowerShell tool became enabled by default on Windows for Bedrock, Vertex and Foundry users. Separately, the tool began passing `-ExecutionPolicy Bypass`. Each change has its own opt-out variable:

```
CLAUDE_CODE_USE_POWERSHELL_TOOL=0
CLAUDE_CODE_POWERSHELL_RESPECT_EXECUTION_POLICY=1
```

The first line opts out of the tool being enabled. The second opts out of the `-ExecutionPolicy Bypass` argument.

**The `/model` command (2.1.144, reversed in 2.1.153).** Instructions for this command depend on the version. In 2.1.144, `/model` changed the model for the current session alone, and a user pressed `d` in the model picker to set a default for new sessions. Version 2.1.153 swapped the roles to match the IDE: a `/model` selection is saved as the default for new sessions, and pressing `s` limits the switch to the current session. Anyone who customized the `modelPicker:setAsDefault` keybinding is told by the 2.1.153 notes to rename it to `modelPicker:thisSessionOnly` in keybindings.json, since the `d` action was replaced by `s`.

**Usage terminology (2.1.144).** The phrase "extra usage" was replaced by "usage credits" across CLI copy. The matching command changed from `/extra-usage` to `/usage-credits`. The changelog notes that the old name still works, so instructions that mention `/extra-usage` remained usable after the rename.